**Giving some Enterprise members Claude in Slack and not others**

To let certain people in an Enterprise organization use Claude in Slack while excluding others, an admin combines groups, a custom role and one toggle. Members are placed in groups at `claude.ai/admin-settings/groups`. A custom role is created at `claude.ai/admin-settings/roles`, with the **Claude Tag in Slack** capability set on or off, and the role editor assigns it to groups. The toggle comes first in the sequence and only an Owner can change it: it is under **Access** on the **Advanced** tab of the Claude Tag **Slack** page, labeled **Restrict to roles with Claude Tag access**.